**Q: I'm putting together a little timeline for a talk and can't remember: did people in Canada or in Europe get Claude.ai and the iPhone app first?**

Europe was first. Anthropic launched Claude.ai and the Claude iOS app in Europe in May 2024, and the launch in Canada followed in June 2024. That sequence comes from a reference answer in the Claude Cookbook's guide on retrieval augmented generation, published in July 2024, where it served as the correct answer to one of the evaluation questions. For your timeline, the two entries are May 2024 for Europe and June 2024 for Canada, each covering both Claude.ai and the Claude iOS app.